**Q: I came across `"ttl": "1h"` in some Claude caching code I inherited. What does it do, and what changes if I delete it?**

TTL stands for time-to-live, the lifetime of a prompt cache entry in the Claude API. With `{"type": "ephemeral", "ttl": "1h"}` as the `cache_control` value, the entry has a 1-hour time-to-live. Delete the `ttl` key, leaving `{"type": "ephemeral"}`, and the entry gets the default of 5 minutes. Caching is still on in both cases; only the lifetime differs. Here are both values on a system block in the Python SDK:

```python
# 5 minutes (default)
system=[{"type": "text", "text": "You are an expert on this large document...",
         "cache_control": {"type": "ephemeral"}}]

# 1 hour
system=[{"type": "text", "text": "You are an expert on this large document...",
         "cache_control": {"type": "ephemeral", "ttl": "1h"}}]
```